On his first day at a manufacturing firm, Tomasz installs Claude Code and learns that company policy sends every outbound connection through one server the network team runs. He asks the help desk whether Claude Code can work with that arrangement.

It can, through its corporate proxy configuration. A corporate proxy routes Claude Code's traffic through an HTTP/HTTPS proxy, and it suits organizations that require all outbound traffic to pass through a proxy server for security monitoring, compliance, or network policy enforcement.

Tomasz gets the proxy address from the network team and sets it in the `HTTPS_PROXY` or `HTTP_PROXY` environment variable. Afterward, running `/status` inside Claude Code shows the proxy his session uses. A proxy is distinct from an LLM gateway, which handles authentication and routing to the cloud provider, though the two can be combined.